**Bringing clearing accounts to zero after swaps**

When a clearing account shows a residual instead of netting to zero, a user of TRES Finance may want it fixed, or may simply want swaps repriced. Such requests are handled by repricing swap transaction legs under ASC 845 (Nonmonetary Transactions). Within the TRES Finance Plugin for Claude Code, the skill that does this work is named `tres-asc845-swap-reprice-skill`.